An offer letter can end up as a `.docx` file that the user routes themselves, or as a DocuSign draft awaiting review before it is sent. In the DocuSign case the letter is uploaded through Chrome and the envelope is set up. These two choices are labeled "Word doc only" and "Send via DocuSign". The job-post-builder skill of Anthropic's Small Business plugin records this offer delivery preference during Phase 1, which settles the path for Phases 5 and 6 ahead of any writing.